`list_tools()` and `call_tool()` are the two essential functions implemented on the custom Python MCP client class in the Claude Academy course "Introduction to Model Context Protocol". `list_tools()` gets all the available tools from the Model Context Protocol (MCP) server, and `call_tool()` executes one specific tool on that server. Both delegate to the session, which is the connection to the server.

```python
async def list_tools(self) -> list[types.Tool]:
    result = await self.session().list_tools()
    return result.tools

async def call_tool(
    self, tool_name: str, tool_input: dict
) -> types.CallToolResult | None:
    return await self.session().call_tool(tool_name, tool_input)
```